**When a grant report shows a shortfall or overspending**

A result that came in under its goal, or a budget line that ran over, calls for a conversation with the program officer before the report is submitted. Two other steps come before submission as well. Every figure gets compared with the organization's program and financial records, and every bracketed placeholder gets filled, either with the missing number or with an explanation written by the user. These steps apply to reports drafted with the `/grant-reporting` skill of Claude for Nonprofits in Claude Cowork.